A new spreadsheet is of little use if the owner forgets to open it, so Anthropic's crm-autopilot skill (in the Small Business plugin) prefers maintaining the boards of a tool the owner visits daily, in one particular case. That tool lets Claude both read and write, treats board items as records, accepts updates column by column, and has a contact timeline with emails, calls, meetings and notes already in it. It is Monday.com, and when an owner already uses it, the skill ranks it above Sheets/Excel and Notion as the place for a lightweight CRM.